**`/etc/claude-desktop/managed-settings.json` as a JSON export**

`/etc/claude-desktop/managed-settings.json` on a Linux device can be a JSON export from Claude Desktop's in-app configuration window, recognizable by its `$schemaVersion` key. To enable preinstalled SSH host programs there, add each key at its nested place, inside the existing object if there is one:

* `codeSurface.sshHostProgramsPreinstalled`
* `autoUpdate.disabled`, for `disableAutoUpdates`
* `workspace.claudeCodeProcessWrapperEnabled`, for hosts with a corporate launcher

Avoid the top level: a key placed there makes Claude Desktop ignore every nested setting, including the connection.